**Q: Amplitude connector for Claude: how many tools, and is there a naming pattern?**

The Amplitude connector's listing in the Claude marketplace names 24 tools. Each name begins with one of seven verb prefixes: `get_`, `manage_`, `query_`, `render_`, `run_`, `search_` or `use_`.

The tools are unevenly spread across those prefixes. Nine start with `get_`, such as `get_amplitude_charts`, and seven start with `use_`, such as `use_amp_dashboards`. Three start with `manage_` and two with `search_`. The remaining three prefixes have one tool each: `query_amplitude_data`, `render_amplitude_chart` and `run_amp`. After the prefix, most names continue with `amp` or `amplitude`, though a few, such as `get_from_url`, contain neither.